**Worked Example: Onboarding a Loan Officer with nCino Mortgage Admin MCP**

Suppose an administrator needs to bring a new loan officer into nCino Mortgage, record a state license and place the person in a branch. nCino Mortgage Admin MCP, a plugin in the Claude marketplace, lets administrators do this kind of work by talking with Claude rather than clicking through the console. Onboarding, adding and updating state licenses, assigning people to branches and regions, and restructuring the org are all within its described scope.

1. **Onboard the person.** The administrator asks Claude to add the new loan officer. The tool whose name matches is `ncino_mortgage_create_loan_officer`, and `ncino_mortgage_get_loan_officer` is its lookup counterpart.
2. **Add the state license.** The matching name is `ncino_mortgage_create_loan_officer_state_license`. For review there are `ncino_mortgage_get_loan_officer_state_license` and `ncino_mortgage_list_loan_officer_state_licenses`.
3. **Change the person's place in the org.** The loan officer tool named for an org change is `ncino_mortgage_change_loan_officer_org`.

Had the license been for an organization, the relevant names would be `ncino_mortgage_create_organization_state_license` and `ncino_mortgage_get_organization_state_license`. The other loan officer tools include `ncino_mortgage_demote_loan_officer`, `ncino_mortgage_disable_loan_officer` and `ncino_mortgage_enable_loan_officer`. All of these names start with `ncino_mortgage_`, as every tool that the plugin lists does.

The marketplace listing says that each action runs against the user's existing permissions and is written to the audit trail, which would apply to all three steps here.